The setup cell of the Claude Cookbook RAG guide notebook (July 2, 2024) installs the Python dependencies for its Retrieval Augmented Generation system. It runs seven `%pip install` commands, one per package, and only the `scikit-learn` command carries the `-U` flag:

```python
## setup
%pip install anthropic
%pip install voyageai
%pip install pandas
%pip install numpy
%pip install matplotlib
%pip install seaborn
%pip install -U scikit-learn
```